**My user connects their calendar ten turns into a chat. Do I have to rewrite the `tools` array to give Claude the calendar MCP server's tools?**

No, `tools` can stay as it is. The Claude Messages API has a beta way to do this, with the headers `inline-tools-2026-09-15` and one of `mcp-client-2026-09-15` or `mcp-client-2026-11-21`. First put the server's connection details in `mcp_servers`, as for any MCP connector request. Then append this system message to `messages`:

```json
{
  "role": "system",
  "content": [
    {
      "type": "tool_addition",
      "tool": {
        "type": "tool_definition",
        "definition": { "type": "mcp_toolset", "mcp_server_name": "calendar" }
      }
    }
  ]
}
```

From that position onward, the tools of the server named `calendar` are available. Leaving `tools` untouched matters because it comes first in the cached prefix, and editing it invalidates the prompt cache for the whole conversation.